Turning a Claude model alias into its model ID is a job for the Models API. A developer sends the alias in the path of a GET request, and the response can be used to determine the model ID behind it. The same response also serves anyone who wants to look up information about one particular model. Both needs are met by the Claude API's beta Get a Model endpoint, `GET /v1/models/{model_id}`.